**Decision guide for administrators: Claude Code 2.1.327**

Version 2.1.327 of Claude Code changed how several organization and repository controls behave. Each situation below leads to the change that applies.

**You want Artifacts off.** Artifacts are what Claude Code's Artifact tool publishes. Once settings turn Artifacts off, the tool refuses calls, and sessions that are already running are included. The publish prompt also stopped offering "don't ask again" in subagents and after a compaction, a background task result or someone else's message.

**You require approval of each new artifact.** In such an organization, an artifact that only a plugin created or allowed can be refused. A session with nobody to ask refuses a new artifact at once and shows no permission prompt.

**You want Code Mode off.** An installed mod that hooks tool calls no longer makes Code Mode refuse to start. An administrator can still keep Code Mode off in managed settings.

**Your repositories carry settings for cloud sessions.** Anthropic-hosted cloud sessions now ignore more of a repository's flag and plugin delivery settings. If a repository sets `CLAUDE_CODE_DISABLE_NONESSENTIAL_TRAFFIC`, those sessions treat it at most as `DISABLE_TELEMETRY`.

**Your users rely on auto mode's fallback.** Auto mode, the permission mode in which a safety check decides on some actions, can fall back to billed classifier requests. Its notice about this now says that an upcoming release removes the fallback, and that each action it would have checked will be asked about or denied.